**Help with learning a codebase and planning the work**

Exploring a codebase and its history, searching documentation, and getting onboarded are tasks of the Discover stage of software development. Planning a project, developing technical specifications, and defining architecture make up the Design stage that comes next. A developer who needs assistance with any of these six early tasks can use Claude Code, the coding agent from Anthropic, which covers Discover and Design as the first and second of its five lifecycle stages.